The `pptx` skill, part of Anthropic's anthropics/skills GitHub repository, gives Claude several rules for text on PowerPoint slides. A slide title should not end with a period. Paragraphs and lists are left-aligned, and centering is reserved for titles. Size contrast also matters: the skill says titles need to be 36pt or larger so that they stand out from body text set at 14-16pt.